**How to write a Skill description that triggers**

A Skill gives Claude custom instructions through a SKILL.md file, and its description field determines when it activates. These steps follow Anthropic's November 19, 2025 article "How to create Skills: Key steps, limitations, and examples."

**1. Write for meaning.** According to Anthropic, Claude chooses skills by evaluating the request against skill descriptions with semantic understanding. It judges contextual relevance and does not match keywords. More than one skill can activate when each addresses a different aspect of the request.

**2. Set the scope.** Aim for a single-purpose skill. Anthropic's three examples mark the range:

- "Content marketing helper" is too broad.
- "Add meta descriptions" is too narrow.
- "SEO optimization for blog posts" is focused enough for specific instructions and broad enough for reuse.

**3. Describe capabilities and scenarios.** Leave out generic keywords, and include action verbs, specific file types and clear use cases. Instead of

```
document processing skill
```

write

```
extract tables from PDFs and convert to CSV format for data analysis workflows
```

The second version names two actions (extract and convert), two file types (PDF and CSV) and a use case.

**4. Test triggering apart from execution.** Triggering is whether the skill activates, and execution is what it produces. When a skill does not activate, broaden the description and add use cases. When it activates but gives inconsistent results, add specificity to the instructions and include validation steps.

**5. Keep your tests.** Build a test case library that covers normal usage, edge cases and out-of-scope requests.